Section 6.5, Study Intervention Compliance, as laid out by the clinical-trial-protocol skill in Anthropic's anthropics/healthcare repository, covers both record-keeping and the response to non-compliance. Compliance is recorded at each visit and reviewed with the participant, and the reasons for any non-compliance are documented. When a participant is non-compliant, the investigator discusses it with them, assesses the barriers to compliance, and provides education and support. If non-compliance persists, study discontinuation is considered per Section 7 of the protocol.